Chats, tasks and Code sessions in Claude Desktop all came under the same web fetch entries on 2027-01-05, when v20.24353.0 was released for third-party (3P) deployments. An administrator's entry for a domain applies in each of the three places. It has a form like `WebFetch(domain:example.com)` and belongs in the setting `disabledBuiltinTools`.